**Existing confidentiality rules carry over to Claude**

The confidentiality rules a nonprofit already follows remain in force when staff begin using Claude on a Team or Enterprise plan. What's typically missing is a brief written statement of how those rules translate to working in Claude. That statement is the bulk of the organization's AI use policy. Claude Academy's advice is to write something short at the outset and keep changing it over time as a living document.